A Standard seat is the free tier of Anthropic's Claude Team plan for scientists. Under promotional pricing it costs $0 per month, against a regular price of $20 per month, and a group needs a minimum of 1 seat. The seat gives access to Claude Science (Anthropic's workbench for scientific research), Claude Code and Cowork. It also comes with plugins for scientific databases and skills, shared projects and file creation, central billing and administration, and single sign-on (SSO).